**Q: I'm new to this. Our team wiki is in Confluence, and I assumed it's the built-in choice for the knowledge base part of Anthropic's Enterprise Search plugin. Did I get that right?**

Not quite. In the Enterprise Search plugin from the anthropics/knowledge-work-plugins repository, the knowledge base category has two included servers: Notion and Guru. Confluence appears for that category under other options, together with Slite. The category's placeholder is `~~knowledge base`, which the plugin's files use to mean whichever knowledge base tool you connect. A likely reason for the mix-up is that an Atlassian (Jira/Confluence) server is included with the plugin, but CONNECTORS.md lists it under the project tracker category rather than knowledge base.